Ten minutes into preparing for a training day, Marcus, a district technology specialist, is clicking around Claude Academy trying to locate his materials. He found the slides easily, but he can't tell whether the presenter notes are somewhere else, and he hasn't spotted the handout for teachers at all.

In the course "AI Fluency for pK-12: Train the Trainer," the kit's three pieces sit in two lessons. The deck (the workshop slides) and the facilitator guide (key points and activity setup for each slide) share a single lesson titled "Deck and facilitator guide." The learner workbook, which goes to the participants, is separate: it is in the last lesson of the course. Marcus opens "Deck and facilitator guide" for his own presenting materials and goes to the final lesson for the workbook.